The product manager of a tutoring app asks her developer for a view of the user's side of an agent session: messages, interruptions, approvals and supplied results, without the agent's own output.

In the Claude API, Managed Agents session events (beta) name their kind in a `type` field, and six types carry the `user.` prefix:

- `user.message`
- `user.interrupt`
- `user.tool_confirmation`
- `user.custom_tool_result`
- `user.tool_result`
- `user.define_outcome`

A separate type, `system.message`, has its own prefix, so a filter made only of `user.` types leaves it out. The developer lists the wanted types in the `types[]` query parameter of the List Events endpoint:

```
GET /v1/sessions/{session_id}/events?types[]=user.message&types[]=user.interrupt&types[]=user.tool_confirmation
```

Note that `user.tool_result` and `user.custom_tool_result` are two distinct types, so a view that covers both kinds of result must name both.